**Checking whether a `REVIEW.md` edit improves Claude Code reviews**

Suppose you edit `REVIEW.md` and want evidence that Claude Code's `/code-review` command does better afterward. Your past pull requests can serve as the test material. Claude Code 2.1.347, released December 14, 2026, added a command that tests `/code-review` on those earlier pull requests so you can judge whether the edit helps. That command is `/eval-builder`. It launched in beta, for paid Claude plans.